**"SharedArrayBuffer is not defined"**

"SharedArrayBuffer is not defined" is an error covered in the Zoom plugin's guide for the Zoom Meeting SDK Web. The guide gives two causes: the cross-origin isolation headers aren't configured, or the browser doesn't support cross-origin isolation. Its fix has three parts. Verify in the DevTools Network tab that the headers are being sent, ensure that they are on ALL responses and not just HTML, and check for conflicting headers from a CDN or proxy.